Missing Claude Code activity in a Claude Enterprise Analytics API response does not prove that developers have stopped using the tool. One cause to rule out is the route that the usage takes. An adoption report built on this API will lack any Claude Code activity for usage that the organization runs through Amazon Bedrock, since the API does not return it.